**The recommended `plugin.json` for distributing a Claude Code plugin**

The "Recommended Plugin" example in the plugin-dev manifest reference shows a `plugin.json` with good metadata for distributing a Claude Code plugin. It has eight fields: `name`, `version`, `description`, `author` (with a name and an email), `homepage`, `repository`, `license` and `keywords`.

```json
{
  "name": "code-review-assistant",
  "version": "1.0.0",
  "description": "Automates code review with style checks and suggestions",
  "author": {
    "name": "Jane Developer",
    "email": "jane@example.com"
  },
  "homepage": "https://docs.example.com/code-review",
  "repository": "https://github.com/janedev/code-review-assistant",
  "license": "MIT",
  "keywords": ["code-review", "automation", "quality", "ci-cd"]
}
```